**Limits of the basic custom tool streaming loop (Managed Agents, Python)**

The basic Claude Managed Agents streaming loop for custom tools iterates one `client.beta.sessions.events.stream` and answers each `agent.custom_tool_use` event according to `evaluated_permission`. It has three limits. Dropped streams and restarts are not handled. A tool error or a failed send stops it. If an interrupt closes a call before the tool starts, for example while someone is approving it, the tool still runs.